Every standup, the owner of a spreadsheet-formula assistant built on Claude reports a slightly higher eval score, and every afternoon he adds more examples to the prompt. Nobody has noticed that the uncertainty range around each new score overlaps the previous ones.

The `/claude-api hillclimb` workflow reads this as a likely plateau. When several consecutive rounds show point estimates drifting up while their intervals overlap, the score has not moved outside noise, however encouraging the line looks.

His next step is to pause content edits and sort the remaining failures by root cause. A fresh analyzer subagent reads the failing transcripts from the train split, the cases used for iterating, and buckets them. Some are artifact gaps, where the model lacked a needed fact and more content can help. Others are grader disagreements or harness problems such as timeouts and rate limits, which another prompt edit cannot fix.